# Removing a Member from an RBAC Group in the Claude API

An RBAC Group (RBAC stands for role-based access control) is a group in an organization whose members are Users. The Claude API takes one User out of one group through the Remove RBAC Group Member endpoint, which is among the API's beta organization endpoints:

```
DELETE /v1/organizations/rbac_groups/{rbac_group_id}/members/{user_id}
```

Two path parameters, both strings, identify the membership. The first, `rbac_group_id`, is the ID of the RBAC Group. The second, `user_id`, is the ID of the User who leaves it. The path reads from the larger object to the smaller one: the group, its members, and then the single member.

Two conditions limit where the endpoint works. The RBAC Groups API as a whole, this endpoint included, is available to Claude Enterprise organizations only. Within such an organization, a group provisioned by an identity provider has the source type `"scim"`, and the API cannot modify the membership of a group of that type.

A successful removal returns HTTP 200 and a `BetaDeletedRBACGroupMember` object:

```json
{
  "rbac_group_id": "rbac_group_012rppKaSVsmTo6NqRDXQXNF",
  "type": "rbac_group_member_deleted",
  "user_id": "user_01WxYzAbCdEfGhJkMnPqRsTu"
}
```

The body names the group in `rbac_group_id` and the User in `user_id`, and its `type` is `rbac_group_member_deleted`. In this example, the User `user_01WxYzAbCdEfGhJkMnPqRsTu` was removed from the group `rbac_group_012rppKaSVsmTo6NqRDXQXNF`.